**Opt in**, the button on Amazon Bedrock's Trusted access programs page, enrolls an AWS account in Zero Data Retention for Platforms, but setup continues after you click it. Next, you check which retention modes your Claude models allow and, where permitted, set the account's retention mode to `none` in each AWS region that you use. You then ask your Anthropic account team to confirm that zero data retention (ZDR) is on. The traffic of eligible end customers, meaning your company's customers who qualify for ZDR, moves into the account only once that confirmation arrives.